**Coming from other webhook systems, I expect a retry to get a fresh ID. Does Anthropic do that for Inference hooks?**

It does the opposite, and that is useful. For Inference hooks (Claude Enterprise only), Anthropic retries a call to your AI security server exactly once, after 100ms, and only when the connection attempt fails. That retry reuses the original `webhook-id` header, along with the same signature. After your server has responded, the exchange is never retried.

Because the value is unique for each delivery yet stable across the retry, `webhook-id` works as an idempotency key: a value that lets you recognize a repeat and process it once. Deduplicate on it, and if you store verdicts, key those records on it.